`echo $HOME` is refused, `ls ; pwd` is refused, yet `cat data.txt|grep x` gets through. One loop in an example Python check for the Claude API bash tool explains all three outcomes:

```python
for token in tokens[1:]:
    if token in SHELL_OPERATORS or token.startswith(("$", "`")):
        return False, f"Shell operator '{token}' is not allowed"
```

`tokens` comes from `shlex.split`, which leaves `data.txt|grep` whole. `SHELL_OPERATORS` is `{"&&", "||", "|", ";", "&", ">", "<", ">>"}`. Before the loop, empty or unparseable commands fail, as does a first token outside `ALLOWED_COMMANDS = {"ls", "cat", "echo", "pwd", "grep", "find", "wc", "head", "tail"}`. The function, which is no enforcement boundary, is `validate_command`.